**Claude Fable 5.2 and captures from older models**

Claude Fable 5.2 can refuse a request captured on an older model before the preserved-thinking check (the match of replayed `thinking` blocks to earlier conversation content) ever runs. The rejected shapes are:

- `thinking.type` set to `enabled` or `disabled`
- `tool_choice` forced to `any` or `tool`
- non-default `temperature`, `top_p` or `top_k`
- an assistant prefill as the last message

Such requests need converting first, because prefix breaks cannot be measured on a request that never reaches the check.